Before approving a teammate's plan to let an AI agent read the company's error tracker, Hannah, a platform engineer at a logistics firm, asks one question: where does the login secret sit while the agent works, and could the agent print it?

In the Sentry triage quickstart for Claude Managed Agents (`managed-agents/sentry` in anthropics/claude-quickstarts), the secret is an `mcp_oauth` credential kept in a vault on Anthropic's platform. It is keyed to the URL of Sentry's hosted MCP server:

```
https://mcp.sentry.dev/mcp
```

Anthropic attaches the credential to the agent's connection to that server and refreshes it with the stored refresh token. Because the credential is injected on the connection, the sandbox where the agent's tools run never holds a token, and the model never sees one.